Omar, a retired engineer researching his family history, changed the typeface of the Claude app to Atkinson Hyperlegible Next. Then he noticed that the long answers from Claude, the text he spends most of his time reading, still appeared in a different typeface. He began pasting them into a word processor to reformat them.

The control he missed is Response font, which determines whether Claude's responses use the same font as the interface. It has two options. Match interface makes responses follow whatever is selected under Interface font, and Anthropic Serif displays responses in that font instead. Omar should open Settings > Appearance, or Settings > General in the older Settings layout, and set Response font to Match interface. Claude's answers then appear in Atkinson Hyperlegible Next along with the interface.